**Q: I liked watching my agent call the mocked tool in launch-your-agent. I figure I can leave the custom-tool mock in place when I put the agent on a nightly schedule?**

That won't work. According to Anthropic's launch-your-agent skill for Claude Managed Agents, the custom-tool mock, where the agent calls a `custom` tool and gets a stubbed answer in-session, is not suitable for unattended schedules. Every call blocks until something answers it. The skill describes this mock as good for shaping tool-call behaviour while the founder watches. For a scheduled agent, the skill's default is the outbox mock, in which the agent writes each would-be action as a JSON file; that style works unattended and on deployments.